To stop Claude Code users from running a model above a chosen effort level, an organization has two controls, and its plan decides which are available. Admins on Claude Enterprise can assign effort limits role by role. An organization on any plan or provider, whether Microsoft Foundry, Amazon Bedrock, Google Cloud's Agent Platform, or another, can enforce a ceiling on the client through the managed setting named `maxEffortLevel`. The two controls can coexist, and when both cover one model the stricter, lower ceiling wins.